A site reliability engineer has written rules that forbid certain commands, and she is tired of watching Claude attempt them in auto mode only to be stopped.

Claude Code 2.1.353 changed auto mode to show Claude the block rules from the user's settings, so that it runs into them less often. The rules shown are those under `permissions.deny`, `autoMode.soft_deny` and `autoMode.hard_deny`, and this works on every provider. Her rules need to live under those keys to be shown.

When auto mode does block a command, the prompt that follows has also improved in 2.1.353. It displays Claude's description of the command, and it comes up only when auto mode gives a reason for the block.